An insurance-claims summarizer has a setup script that runs three steps before any work begins: it registers a place for the tools to run, uploads packaged instructions, and uploads the claim documents. The company now wants AWS to operate and bill the agent.

Claude Managed Agents is available in beta on Amazon Bedrock, but all three setup steps need rewriting, because the environments API, the Skills API and the Files API of the Claude API don't exist there. The session's `environment_id` takes an Amazon Resource Name (ARN) that selects the sandbox where tools run. Skills become folders in that sandbox, and a new session names the claim files and folders in the sandbox. If the sandbox is Amazon Bedrock AgentCore Runtime, both skills and files can be kept in Amazon S3.